Connectors link Claude to other systems, including Google Drive, Gmail, Microsoft 365, Slack, a CRM via a custom connector, and others. With a connector, Claude can read from the system when that is relevant to what a user asks. On Claude Team and Enterprise plans, Claude can also take actions in the connected system if the organization allows them.